**Q: Our agent is append-only by design and never rewrites anything it has sent. If a thinking block stops matching, I want to hear about it immediately. Which setting?**

Choose `"error"` for `prefix_mismatch_behavior`. On Claude API models with preserved thinking, such as Claude Fable 5.2, a mismatch means that the `system` prompt, `tools` or earlier messages differ from what a `thinking` block's `signature` recorded. `"error"` fails that request loudly, which suits a harness where a mismatch can only be a bug. Confirm the append-only claim first by replaying real conversations. If that measurement found a cause of mismatches that you haven't fixed, `"error"` must stay out of production, because requests that replay the stale blocks would fail.